Noah is wiring a low-code workflow tool to add warehouse supervisors to an access group in his company's Claude Enterprise organization. The tool's HTTP step asks for a header name and value for credentials, and he has an API key but does not know how to present it.

Anthropic's example request for the Add RBAC Group Member endpoint (`POST /v1/organizations/rbac_groups/{rbac_group_id}/members`) sends the API key as a bearer token. The header name is `Authorization`, and the value is the word `Bearer` followed by the key:

```bash
-H "Authorization: Bearer $ANTHROPIC_API_KEY"
```

Noah fills the form in the same way, substituting his key for `$ANTHROPIC_API_KEY`. The request then carries the supervisor's `user_id` in a JSON body. This Claude API endpoint, which adds a User to an RBAC Group, is offered to Claude Enterprise organizations only.